If the key of your certificate authority (CA) must stay outside a Claude Enterprise MCP tunnel deployment, two of the three certificate options are ruled out. A setup token leaves the key in the deployment, and so does supplying only your own CA. What remains is issuing the proxy's certificate yourself while the key stays in your certificate system, the option named your own server certificate.